The Zoom Video SDK for Windows has multi-platform support covering x64, x86 and ARM64, according to the `video-sdk/windows` skill. That skill is part of the Zoom plugin, a partner-built Claude plugin in Anthropic's `knowledge-work-plugins` GitHub repository, and it gives this support as one entry in its feature list, worded "Multi-platform support (x64, x86, ARM64)".